**Q: Which Claude model did cubic pick for code review, and why?**

cubic chose Claude Sonnet 4 for its AI-powered code review platform. Anthropic's case study on the company gave two capabilities as the reasons. The first was the model's ability to work with development tools, which lets cubic give it tools for navigating a codebase and finding problems. The second was its well-calibrated confidence assessment, meaning that the confidence the model reports tends to match how often it turns out to be correct. The case study called both capabilities critical to cubic's selection.